**Narrowing a report to chosen projects with the Java SDK**

To see figures for only a few projects, collect their IDs from one report and pass them to a second. The steps work for both the usage endpoint and the cost endpoint of the Usage and Cost Analytics API, which accept identical project and project tag parameters. The feature is in beta, with the header `analytics-usage-cost-2026-08-24`.

1. **List the projects.** Put `claude_project_id` in `groupBy`. That parameter takes whatever would follow `group_by[]=` in a URL, and this value yields one row for each project. Because the request groups by project, the grouping limits apply to it, including a longest range of 31 days.
2. **Read the IDs.** In Java, each row carries the ID as `claudeProjectId`.
3. **Filter.** Pass the IDs in `claudeProjectIds`, and the SDK writes them as `claude_project_ids[]=claude_proj_...`. A project that was upgraded has more than one ID, so include an entry for every one.
4. **Optionally filter by tag as well.** The `tags` parameter nests each tag key and its values under `claudeProject`. Its JSON form is:

```json
{"claude_project": {"cost_code": ["CC-4410"]}}
```

If the second request only filters, by project or by tag, the limits on grouping by project or project tag don't govern it. They return as soon as `groupBy` contains `claude_project_id`, a project tag, or both.

The SDK doesn't hide a tag filter. It places `cost_code` and `CC-4410` in the URL, so both can appear in request logs.